Kwame wrote a working connector in TypeScript that lets AI applications query his team's build logs. Now he must produce a Go version, and he plans to translate it line by line, expecting the same names and structure on both sides.

That expectation does not match how the official Model Context Protocol (MCP) SDKs are designed. Each SDK follows the idioms and best practices of its own programming language, so the Go SDK is shaped around Go conventions and the TypeScript SDK around TypeScript conventions. What carries over is the shared support: both create MCP servers that expose tools, resources, and prompts, build clients that connect to servers, and handle local and remote transports. Kwame should keep his design and write the Go code from the documentation and examples at go.sdk.modelcontextprotocol.io instead of copying the shapes of his TypeScript code.